**Our team deploys Claude on Google Cloud, another team uses AWS. Will we each need our own rules for turning off thinking?**

A single rule serves both teams. Turning off thinking is stable on the Claude API, Amazon Bedrock, Amazon Bedrock (bedrock-runtime), Claude Platform on AWS, both variants of Claude Models on Google Cloud (Anthropic managed and Google managed) and Microsoft Foundry. On every one of them, the `thinking.type` value follows the model: Claude Sonnet 5.5 takes `between_tools`, and Claude Haiku 5.5 and Claude Opus 5 take `disabled`. The effort limit is identical everywhere too, with each of those three models requiring `high` effort or lower. For those models, shared code can choose the value by model and ignore the platform.